An engineer on a game-master chatbot is building a dashboard that counts how many pieces of outdated reasoning reach Claude Fable 5.1. She needs to know what to parse and whether a response reports one flag or several.

On the Claude API, a thinking block fails the prefix check when `system`, `tools`, or an earlier message changed after it was produced. With `prefix_mismatch_behavior` unset, Claude Fable 5.1 might receive such blocks with no error. Sending the beta header `thinking-binding-controls-2026-08-01` adds an `input_transformations` array to the response, and every block that failed yet reached Claude has a separate entry there:

```json
{
  "input_transformations": [
    {
      "type": "thinking_mismatch_allowed",
      "path": "messages.1.content.0",
      "reason": "prefix_binding_mismatch"
    }
  ]
}
```

Her dashboard counts the entries whose `type` is `thinking_mismatch_allowed`. Three failing blocks produce three entries, each naming its block in `path`.